**Could I reuse one reminder slot in the history and just rewrite its text each round? Claude has stopped reading the old wording anyway.**

No. A system message with `clear_at: "next_user_message"` (beta header `mid-conversation-system-clear-at-2026-08-21`) goes after the user message carrying the `tool_result` blocks. The Claude API clears it when the following user message arrives, even one made up only of `tool_result` blocks. Clearing means that Claude stops reading it, and nothing more.

The message is still part of the history. On models with preserved thinking, rewording or deleting it makes the thinking after it invalid. Keep every reminder in `messages` exactly as sent, cleared or not, unless it holds something you must remove. For new wording, append a new reminder. On Claude Sonnet 5.5, avoid adding one after every tool result.